Two small surprises meet the maintainer of a ferry-timetable chatbot that calls Claude through `AnthropicBedrock` in TypeScript, after moving `@anthropic-ai/bedrock-sdk` and `@anthropic-ai/sdk` to v1 (API version `2026-10-21`).

First, a startup message that printed whether a key was loaded now says none is. It inspects `client.authToken`, where v0 kept the Bedrock key. Version 1 keeps it in `client.apiKey`, so the check has to read that property.

Second, the maintainer wants the production build to stop using the key and sign requests with AWS credentials. On the v1 AWS and Bedrock clients, passing `apiKey: null` now clears the key, and the client then signs with AWS credentials.